**Get Session (Claude API, beta)**

Get Session is a beta endpoint of the Claude API that returns one Managed Agents session. Its route is `GET /v1/sessions/{session_id}`, and the caller puts the ID of the wanted session in place of `{session_id}`. Each call retrieves a single session, the one named in the path. For a session whose ID is `sesn_011CZkZAtmR3yMPDzynEDxu7`, the request line is:

```
GET /v1/sessions/sesn_011CZkZAtmR3yMPDzynEDxu7
```